**Q: I'm parsing streamed Claude API responses by hand and keep seeing a field named `index` next to the bits of text. I've been ignoring it. What's it for?**

The `index` field tells you which content block a given text delta belongs to. A content block is one piece of the response's content, and a text delta is an increment of text that arrives while the response streams. Use `index` to track each block and to apply incoming text to the right one: when a text delta arrives, look up the block that its `index` identifies and update that block's content. This description follows the Claude documentation used in the Claude Cookbook guide "Retrieval augmented generation", published July 2, 2024.